Matching IDs don't let you skip the setup step. Agents on a self-hosted Claude Managed Agents server name models by Claude API ID, and your account may use that very ID with the `vertex` provider (Claude Models on Google Cloud (Google managed)) or the `foundry` provider (Microsoft Foundry). A model newer than the server's release has to be added all the same. Map the Claude API ID to itself in `model_id_overrides`, then restart the servers.